Gareth computes how many minutes Claude's note-taker spent on hold in each meeting by subtracting pause times from resume times. He also sees some pauses attributed to the system instead of a person and assumes they are glitches.

Both readings need correcting. In the Compliance API activity feed (`GET /v1/compliance/activities`), the `meeting_assistant_updated` activity for the Claude Meetings assistant has an `action` field, and the values `paused` and `resumed` record the request, which may not take effect. His subtraction measures the time between two requests, not a confirmed pause.

The system attribution is expected too: the `actor` of a `paused` record is the system when someone in the meeting asked the assistant itself to pause. Gareth relabels his columns "pause requested" and "resume requested" and keeps the system-attributed pauses in his report.